**The passages my recipe bot retrieves for Claude are so-so. My call is just `vo.embed(texts, model="voyage-4")` for everything. Anything obviously missing?**

Yes: `input_type`. For any retrieval task with Voyage AI embeddings, including RAG (retrieval-augmented generation), this parameter should be set. Don't omit it, and don't pass `input_type=None`. Label the stored recipes as documents and the user's question as a query, as in this Python:

```python
import voyageai

vo = voyageai.Client()

recipes = ["Roast the carrots with cumin.", "Simmer lentils until soft."]
doc_embds = vo.embed(recipes, model="voyage-4", input_type="document").embeddings

question = "How do I cook lentils?"
query_embd = vo.embed([question], model="voyage-4", input_type="query").embeddings[0]
```

Telling Voyage AI which role a text plays can produce better dense vector representations, and that can raise retrieval quality. Your existing recipe vectors were made without the label, so embed them again as documents.